**Q:** Python SDK, Claude Tag credentials: where does the Bundle ID go when I create one, and how do I get the new ID?

**A:** Pass the Bundle ID as the first positional argument to `create`, and read `id` from the returned object. This example adds a Google service account credential through the Claude Tag API (beta, Claude Enterprise organizations only):

```python
from pathlib import Path
import anthropic

client = anthropic.Anthropic()

credential = client.beta.organization.claude_tag.bundles.credentials.create(
    "capp_011CZkZjLP1cWxj5EtMmdgbq",
    display_name="Cloud Storage reports",
    allowed_hosts=["storage.googleapis.com"],
    auth={
        "type": "gcp_service_account_key",
        "key": Path("service-account-key.json").read_text(),
        "scope": "https://www.googleapis.com/auth/devstorage.read_only",
    },
)

print(credential.id)
```

Here `capp_011CZkZjLP1cWxj5EtMmdgbq` is the Bundle ID, while `display_name`, `allowed_hosts` and `auth` are keyword arguments. The key file's text is read into `key`. The printed credential ID starts with `apc_`, and the request needs an Enterprise Admin API key.